**How many tokens did that run use?**

The token total for a single workflow run in Claude Managed Agents (beta) comes from the session's thread list. That list includes archived threads with status `terminated`, which makes the method work after the run has finished. Fetch every page: send the `next_page` value from one response as `page` in the next request, and stop when `next_page` is `null` or absent. Ignore threads without a `usage` field, and add up the token counts in `usage` for the rest that belong to the run. The field that ties a thread to its run, the execution of an agent-written workflow program, is `workflow_run_id`.